Grace manages Claude Tag for a sales organization. She already has a bundle, a group of access entries applied together to chosen Slack workspaces and channels, for the account teams. She wants usage instructions for their tools to follow that same coverage without a second list to maintain.

A plugin, a packaged set of reusable skills, can be added to the bundle itself. On the bundle's page, under **What's in it**, Grace clicks **Add** and chooses **Plugin**. It then applies wherever the bundle applies.

When she connects a new service, there is a shorter route. If the connect form shows a checkbox to include the service's plugin, she leaves it selected, and the plugin is added along with the credential.

Sessions in the channels where a plugin is added pick it up automatically. This covers new threads only.